# How the mcp-tunnels Plugin Connects Claude to a Private Server

The mcp-tunnels plugin, written by Anthropic and kept in the anthropics/claude-plugins-official repository, connects Claude to an MCP server that runs inside a private network. It does so through an Anthropic MCP tunnel, in which traffic flows over an outbound-only connection. Because the connection is opened from the inside, the origin needs no inbound ports, no public exposure and no IP allowlisting.

On the host, the plugin builds a small stack of containers, each with its own job.

The **mcp-proxy** container is Anthropic's proxy. It terminates the inner TLS connection using a certificate that the user controls, validates the IP addresses of upstream servers (the MCP servers it forwards to), and routes requests by hostname.

The **cloudflared** container is the tunnel agent. It connects outbound-only to the Anthropic tunnel edge, and it shares the network namespace of mcp-proxy.

A third container, **hello-mcp**, is optional. It is a FastMCP sample server, and it is included only when the user has no MCP server to expose yet.

Once these containers are running, Claude reaches the routed server at an address of this form:

```
https://<subdomain>.<your-tunnel-domain>/<path>
```

Nothing on the host listens on a public port while that address is in use. The outbound link held by cloudflared carries the traffic, and mcp-proxy sends it to the upstream server according to the hostname.